**The primary thread in Claude Managed Agents: special for intent, not for stopping**

A multiagent session in the Managed Agents beta has a primary thread, where the client talks to the coordinator, and child threads for subagents. Two features treat the primary thread in ways that are easy to confuse.

For the `auto` tool permission, the primary thread is the only place where the client's intent is established. Intent comes from the text of the client's `user.message` events and from the description inside a `user.define_outcome` event. Suppose a coordinator tells a subagent, "Go ahead and overwrite the report files." That sentence sits in the subagent's thread and was written by the coordinator, so it does not count as the client's intent. The client has no messages of its own in that thread either. The sentence is still visible to the server, however, and like other text in the session it may influence the decision, possibly toward allowing the call.

For interrupts, the primary thread is not the default target. A developer who sends messages to the coordinator might assume that an unaddressed `user.interrupt` stops the coordinator alone. It actually reaches every non-archived thread, primary included. Narrowing it takes a `session_thread_id`, as in this Python call:

```python
stop_one = {"type": "user.interrupt", "session_thread_id": subagent_thread_id}
client.beta.sessions.events.send(session.id, events=[stop_one])
```

Dynamic workflows add a condition. Open workflow runs and their threads respond to interrupts under their own rules, and those rules apply equally whether the event omits `session_thread_id` or carries the primary thread's ID.